**Example: `awsAuthRefresh` with `aws sso login`**

`awsAuthRefresh` can hold an `aws sso login` command so that Claude Code on Amazon Bedrock repeats the SSO sign-in when it detects expired AWS credentials. This settings file entry signs in with a profile called `myprofile` and sets `AWS_PROFILE` to that same profile in the `env` block:

```json
{
  "awsAuthRefresh": "aws sso login --profile myprofile",
  "env": {
    "AWS_PROFILE": "myprofile"
  }
}
```

Replace `myprofile` in both places with the name of your own AWS SSO profile.